# How Claude Code carries knowledge between sessions

Every Claude Code session opens with a fresh context window. Two mechanisms carry knowledge from one session to the next, and they differ mainly in who does the writing.

**CLAUDE.md files** are written by you. They are markdown files in plain text that hold instructions and rules, such as coding standards, workflows and project architecture. A CLAUDE.md file can cover a project, a single user or a whole organization, and Claude reads it at the start of every session. This is the mechanism to choose when you want to guide Claude's behavior deliberately. A repository that keeps its instructions in `AGENTS.md` files can use those as its project instructions, because Claude Code can read them in place of CLAUDE.md.

**Auto memory** is written by Claude. It consists of notes on learnings and patterns: your preferences, the corrections you give, and project context that Claude can't derive from the code. Its purpose is to let Claude learn from corrections without manual effort on your part. Auto memory is scoped per repository and shared across that repository's worktrees. Subagents can maintain their own auto memory as well.

The two also load differently. CLAUDE.md files go into every session. Auto memory goes only into sessions that have auto memory turned on, and the amount is capped at the first 200 lines or 25KB of the file `MEMORY.md`.

| | CLAUDE.md files | Auto memory |
| :- | :- | :- |
| Author | You | Claude |
| Content | Instructions and rules | Learnings and patterns |
| Scope | Project, user or organization | One repository, across its worktrees |
| Loaded into | Every session | Sessions with auto memory on, up to the cap |